**Should I bother reading the plan in the Cowork sidebar?**

*I've run a few market sizing jobs in Claude Cowork and usually ignore the plan it shows. Is there a reason to look, and at what?*

Yes, read it, and do so before it runs. Cowork builds a research plan that is visible in the sidebar, and the time to review it is before Claude starts pulling data. Check three things: whether it covers the right segments, the right geographies and the right frameworks. For a sizing of enterprise project management software in North America, for example, confirm that the plan targets the enterprise segment, keeps to North America and uses the framework you asked for.